**Spotting a lost thinking block in the diff and the header**

When a message goes back to the Claude API with one of its `thinking` blocks gone from the middle of the chain, two places reveal it. The `prefix_diff.py` script, run on the pair of requests, prints:

```
! messages[i] re-sent with a different set of thinking blocks
```

The API's own diagnosis header attributes the failure to preserved thinking's chain check, which concerns the sequence of thinking blocks. No descriptive pattern word accompanies it; the header reads `kind=predecessor_missing; pattern=not_applicable`.